**My tool runs in many organizations. How should it detect scanning settings?**

*I'd like my Claude Plugins API deploy script to skip its content scan checks wherever scanning is disabled. Which response should it inspect?*

None will tell you, because no field of the Plugins API shows whether content scanning is on. Default to treating a blocking result as blocking, and skip the checks only where someone actually knows that scanning is off. A setting in your own script's configuration is one way to record that knowledge.

With scanning off, a scan normally blocks nothing, and work on the plugin version can go ahead. Warn your users about the catch, though: the result stays stored, and if someone turns scanning on later, it counts from that moment.